Five steps lead from a user's description of a customer situation to a reviewed reply: understanding the context, researching context, generating the draft, running quality checks, and offering iterations. This sequence is the workflow of /draft-response, the skill for drafting customer-facing responses in the customer-support plugin that Anthropic publishes in its anthropics/knowledge-work-plugins repository. Research is done ahead of any drafting, and offering revisions is the final step.